**`max_uses` is 2. One turn made more than two advisor calls. Bug?**

Check how you resumed that turn. The `max_uses` parameter of the Claude Messages API advisor tool (beta, header `advisor-tool-2026-03-01`) normally limits how many times the executor model can consult the advisor model over an entire turn, even one that spans several requests.

Resumption tokens change the scope. When you pick a turn back up with a resumption token, which is part of the beta Resumable Messages feature, the limit is applied to every request separately. Each resumed request can therefore make up to two advisor calls with your setting, and the total for the turn can go above two. That is expected behavior, so don't treat `max_uses` as a turn-wide ceiling when you use resumption tokens.